**Only the first of several agent messages appears**

Tomasz maintains a support tool pinned to an older release of the TypeScript Agent SDK. When other agents send his session several messages and they end up in one turn, his interface displays just the first. His code renders the `body` field of the `peer` origin, which identifies a message from a teammate, subagent or other Claude Code session.

The cause is the version. Before Claude Code v2.1.299, a merged turn's `body` field contains only the first message. On those versions, his app should render the message text in `message.content` as plain text for every peer message, with its tags and any notes.

From v2.1.299, he can render `name` and `body`, and use plain text only when `body` is absent. The SDK version tracks the bundled Claude Code version by patch number, so the matching release is Agent SDK v0.3.299 or later.